**The session went idle with the task half done and no error event. Where does Claude Managed Agents say that it was cut short?**

*Rust SDK. I suspect the agent refused, but I'd like to confirm it in code.*

Check `stop_details` on the `SessionStatusIdle` event from the beta session stream. The field is optional. When it holds a value, the session stopped early, and `details.kind()` names the cause, such as a refusal. The same event also has `stop_reason`, and `idle.stop_reason.kind()` gives you the stop reason, so you can log both from one match arm.

```rust
use anthropic::types::beta::sessions::events::BetaManagedAgentsStreamSessionEvents as Event;

if let Event::SessionStatusIdle(idle) = event {
    if let Some(details) = &idle.stop_details {
        eprintln!("Cut short: {}", details.kind());
    }
    println!("Stop reason: {}", idle.stop_reason.kind());
}
```